# Four kinds of silence in a Security posture report

A daily report that compares stored attestation activities with the Compliance API's Security posture endpoint can say nothing about a control for very different reasons.

The first is agreement. Suppose the store holds an `attested` activity for `directory_sync_enabled` with `accepted_risk`, created at `2026-10-20T15:04:00.220114Z`. The response shows `failed_check_accepted_risk`, `state` `in_force`, and an `attested_at` at that same time. The times are equal and the values pair, so the control fits row 1 of the check's decision table, a Match, and nothing needs doing.

The second is exclusion. For `allowed_invite_domains`, nothing is stored, and the response gives `status` `descriptive` with `attestation` `null`. Set-aside rule S4 skips entries that are `descriptive`, `not_applicable`, or `not_evaluated`, so this control is never compared.

The third is a limit of the method. On an automatic control, the response may leave an attestation out. If the activity for that attestation is also missing from your store, the check cannot detect the gap. Either the response holds no trace of the attestation, or it shows just `status` `failed`, which resembles the automatic check's own result.

The fourth affects a whole organization. A 404 means the organization was not read on that run, so none of its controls were compared. When an organization that once returned a 200 returns a 404 on several runs in a row, the possible explanations are that the Security posture page was turned off for it, that it was deleted, or that your access, Security posture, or the endpoint ended for it. That case needs a person, once.